`limit=1` on the Claude API's List Workspaces For Service Account endpoint (`GET /v1/organizations/service_accounts/{service_account_id}/workspaces`) asks for one result per page, but the first page may return up to 2 entries. The two are the implicit entry (`implicit: true`, returned when the service account has no explicit default-workspace membership) and one explicit membership. The extra entry is included so that a pagination cursor can be derived.